Scrolling with the mouse wheel in Claude Code's fullscreen mode under tmux works without turning on a tmux mouse setting. For that reason, version 2.1.326, released November 16, 2026, dropped a tmux notice that had claimed otherwise. The notice had told users that the wheel needed `set -g mouse on`.